An email from IT says that Claude is now available in Excel for everyone at the agency. Noor, an account manager on a MacBook, opens a workbook and sees nothing new. Her colleague Ben, on a Windows desktop, tells her to look under Home, but his directions do not match her screen.

An admin's deployment of Claude for Excel leaves one step for each user: activating the add-in. The menu differs by platform. On Mac, Noor goes to Tools, then Add-ins. On Windows, Ben goes to Home, then Add-ins. After activating the Claude add-in there, each of them signs in and can start working. Noor's MacBook also has to run macOS 13.3 or later with Excel version 16.46 or later, build 21011600 or later.